# Decision Guide: Returning to Earlier Work in Claude Code

Claude Code has separate CLI commands for continuing a conversation, resuming a session, attaching to a background session, and surveying background sessions. Match your situation to a row.

| Situation | Command |
| :- | :- |
| You want the last conversation held in this directory | `claude -c` |
| You want that same conversation, continued via the SDK | `claude -c -p "Check for type errors"` |
| You know a session's ID or name | `claude -r "auth-refactor" "Finish this PR"` |
| You want a background session in this terminal | `claude attach 7c5dcf5d` |
| You want to monitor or dispatch parallel background sessions | `claude agents` |

**Choosing between `-c` and `-r`.** The `-c` flag takes no session argument, because it selects the most recent conversation in the current directory. The `-r` flag is followed by a session ID or name and then a query, so it suits a session that you can identify.

**Choosing `attach`.** The command `claude attach <id|name>` is the one for background sessions. An ID such as `7c5dcf5d` identifies the session. Supplying part of a running session's name instead requires Claude Code v2.1.290 or later.

**Choosing `agents`.** This command opens agent view, where parallel background sessions are monitored and dispatched. Agent view opens only in an interactive terminal. If you care about one project, `--cwd <path>` restricts the view to sessions started under that directory.